**My job loops until the scan status leaves `processing`. The API times scans out eventually, so I don't need a cap, right?**

You do need one. The Claude Enterprise Plugins API sets no time limit, so the cutoff has to come from your job; 15 minutes is a reasonable example. Most content scans complete in about 1–2 minutes.

Check a scan by reading the version:

```
GET /v1/organizations/plugins/{plugin_id}/versions/{version}
```

When `content_scan` is `null`, the version wasn't scanned and there is nothing to wait for. Otherwise, repeat the request every 30 seconds until `content_scan.status` is something other than `processing`, or until your own limit is reached.